**Q: Claude Tag pulled an account record from our CRM into the thread. It looks plausible, but how should I verify it, and what do I do if it's wrong?**

Open the same record in the CRM and compare it with what Claude posted. The method is the same for any connected tool, and it comes down to three questions:

1. Is Claude's version current?
2. Is anything missing that you can see in the tool itself?
3. Did Claude say where each figure came from?

When something is off, say so in the thread, and Claude corrects itself. In a public channel, a colleague can also reply in that thread with a correction, and Claude takes it.